A warehouse app lets staff type a part name, and Claude calls an inventory tool and reports the shelf number. The developer has timed it at `low` effort and it still lags. His parser was also written to expect nothing but plain text and tool calls.

Setting `thinking.type` to `"disabled"` in the Messages API request matches both needs. With this value Claude doesn't think at any point in the turn, and the response contains only text and tool calls. Claude Haiku 5.5 and Claude Opus 5 accept `"disabled"`, provided effort is `high` or lower. In the Python SDK the argument is `thinking={"type": "disabled"}`, with no other field inside `thinking`. One quality risk matters for this app: with no thinking, Claude can skip a tool call that it needs or write a tool call as plain text.